**Q: We run the Claude apps gateway for a team on Claude Desktop. Did Claude Code 2.1.281 change anything for desktop policies or telemetry?**

It changed both. On the policy side, Claude Code 2.1.281 added gateway support for newer Claude Desktop keys inside `desktop` policy blocks. `blockReadsOutsideWorkingDirectories` and `disableBypassPermissionsMode` are among the newly supported keys.

For telemetry, the same release added a `telemetry.resource_attributes` option to the Claude apps gateway config. It puts fixed labels on the telemetry that comes from Claude Desktop sessions and from `/login` sessions.